**Same setting, different capitals**

Two engineers at a car-wash chain share one agent configuration. The first prototyped it and left a note saying "enable it under `multiagent`, then `workflows`." The second is porting the membership-analytics service to C# and cannot find either name spelled that way.

Both names belong to dynamic workflows, the Claude Managed Agents feature (in beta) that lets an agent write workflows and start runs of them. A workflow is a program the agent writes to run many agents and combine what they return, and a workflow run is one execution of it. The on/off control is the `workflows` setting in the agent's `multiagent` block. In C# and Go the spelling is capitalized: the block is `Multiagent` and the setting is `Workflows`. The C# engineer should look for those forms, and the same setting later turns the feature off again.